Samuel is used to decorating one Python function per URL in Flask. His Model Context Protocol (MCP) server, however, receives its POST requests at a single address, and he is unsure how to split the work among functions.

SEP-2243, the MCP proposal created 2026-02-04 for headers on the Streamable HTTP transport, shows manual dispatch. One handler reads the `Mcp-Method` header, which mirrors the JSON-RPC `method` field, and branches on its value:

```python
@app.route('/mcp', methods=['POST'])
def mcp_handler():
    method = request.headers.get('Mcp-Method')
    if method == 'tools/call':
        return handle_tools_call(request)
    elif method == 'resources/read':
        return handle_resources_read(request)
    # ... etc
```

This extra code is needed because Flask strongly favors path-based routing. The snippet covers dispatch only; a server that processes the body MUST also validate that headers match it. SEP-2243 is Final and historical, so Samuel treats the current MCP specification as authoritative.